**Q: I'll be checking the same customer's health in Claude Cowork again and again. Do I have to re-explain what counts as healthy every time?**

You can avoid that by creating a Cowork project. Start from the account's working folder, the folder on your machine that holds files such as the usage export and success plan and that Cowork reads from and writes to. Create a Claude Cowork project from that folder, and your health criteria, instructions and memory stay attached to it. This is the step to take when you track an account on an ongoing basis.